A junior administrator at a nonprofit has filled in the Microsoft Foundry resource name and API key and is about to export the profile. Her colleague asks how the app will know which Claude models to offer, and she has no answer yet.

One required setting is missing. A Microsoft Foundry deployment of Claude Desktop on 3P, which is Claude Desktop configured for a third-party inference provider, must also set `inferenceModels`. Its value is a list of Microsoft Foundry deployment names, meaning the names given to the model deployments in Foundry.

In the app she opens **Developer > Configure Third-Party Inference…**, goes to **Models** and adds at least one **Model list** entry with a deployment name. After that she clicks **Export** to produce a `.mobileconfig` file for macOS or a `.reg` file for Windows and deploys it with MDM.